**Field-by-field reference: `workflows` and `advisor` in the Claude Managed Agents `multiagent` object**

Two capabilities of Claude Managed Agents are switched on inside the `multiagent` configuration. Both use `type: "enabled"`, which makes them easy to confuse, but they do different jobs and take different fields.

**Dynamic workflows.** This capability lets the agent run many agents in phases.

```
multiagent: {type: "multiagent_20261001", workflows: {type: "enabled"}}
```

- `type` on the outer object is the exact string `multiagent_20261001`.
- `workflows` holds `type: "enabled"`.
- The setting may be used together with a roster of agents.
- Its companion lives outside `multiagent`: a line in the agent's system prompt says when to start a workflow run.

**Advisor.** This capability gives the session an advisor that it can consult partway through a turn.

```
advisor: {type: "enabled", model}
```

- The `advisor` key is nested inside `multiagent`.
- Next to `type: "enabled"` it takes a `model` field. That field is written inside `advisor` and is separate from the top-level `model` field of the agent.
- Consulting the advisor involves consultation threads.
- What the advisor delivers comes in one of two forms, plaintext or redacted.

| | `workflows` | `advisor` |
|---|---|---|
| Parent object | `multiagent` | `multiagent` |
| Fields shown above | `type` | `type`, `model` |
| Purpose | many agents working in phases | someone to consult mid-turn |
| Related concept | system-prompt line that starts a run | consultation threads |

A developer who wants breadth across a large body of work reaches for the first column, and one who wants a session to be able to ask for advice during a turn reaches for the second.